**Delete a Memory Store on Google Cloud, Anthropic managed (beta)**

On Google Cloud (Anthropic managed), the beta Delete a Memory Store endpoint is called through `claude.googleapis.com`. The URL contains the project, the `global` location and the workspace ID, and the bearer token comes from `gcloud`. The request deletes the store with all its memories and memory versions, and it can't be undone.

```bash
curl https://claude.googleapis.com/v1/projects/$ANTHROPIC_GOOGLE_CLOUD_PROJECT/locations/global/workspaces/$ANTHROPIC_GOOGLE_CLOUD_WORKSPACE_ID/invoke/v1/memory_stores/$MEMORY_STORE_ID \
    -X DELETE \
    -H 'anthropic-version: 2026-10-21' \
    -H 'anthropic-beta: agent-memory-2026-07-22' \
    -H "Authorization: Bearer $(gcloud auth application-default print-access-token)"
```